# Troubleshooting: null or absent fields in Get Chat Project Usage rows

This entry applies to the Claude API's beta endpoint `GET /v1/organizations/analytics/apps/chat/projects`, which returns per-project activity for Claude Enterprise organizations and needs an API key with the `read:analytics` scope. Several fields in the rows of its `data` array can be null or missing by design.

**The timestamp parser fails on `created_at`.** This field normally holds the project's creation time in RFC 3339 format, such as `2019-12-27T18:11:19.117Z`. If the project was deleted before attribution was recorded, the value is null, so test for null before parsing.

**Reading `created_by.email_address` throws an error.** The whole `created_by` object can be null for either of two reasons: the project was deleted before attribution was recorded, or the account of the person who created it is gone. When the object is present, it has `id`, `email_address` and `type`, and `type` is always `"user"`.

**`distinct_conversation_count` is null.** An aggregated row reports null when the distinct count cannot be computed. Treat it as unknown, because null is not the same as zero conversations. The other two metrics, `message_count` and `distinct_user_count`, are always numbers.

**There is no `user_id` or `rbac_group_id`.** Each appears only when the request grouped by that dimension. Add `group_by[]=user_id` to get `user_id`, or `group_by[]=rbac_group_id` to get `rbac_group_id`.

**`rbac_group_name` is null next to a valid `rbac_group_id`.** The RBAC group, a group of users identified as `rbac_group_...`, has been deleted or its display name could not be resolved. Use `rbac_group_id` as the key, since it remains stable.